To let teammates install plugins from a catalog you control, your Claude Code plugin marketplace has to be somewhere they can reach. The order matters: first confirm that a plugin installs from the marketplace on your own computer, since passing `claude plugin validate` doesn't prove that an install will work. After that local install succeeds, take the marketplace directory, such as `my-marketplace/`, and push it to a git host. That push is how the marketplace gets hosted.